**Worked example: five uploads with no readable label**

A Claude Enterprise organization uses Inference hooks with file checks (beta), so its AI security server gets a file frame for each covered upload and returns allow or deny. **Send file content** is off, so `content` is `not_sent`. That has no effect on `sensitivity_labels`, the report on Microsoft Purview labels, and the server decides from the rest of the frame by its own policy.

```json
{"type": "unreadable", "reason": "encrypted"}
```
The file can hold a label, but it is encrypted or rights-protected. Not every protected file gives this reason, so a rule on `encrypted` won't catch them all.

```json
{"type": "unreadable", "reason": "legacy_binary"}
```
This is an older binary Office file with no label that could be read. Had its label been readable, the type would be `found`.

```json
{"type": "unreadable", "reason": "too_large"}
```
The label data, or the structure around it, needs more than the read allows. The organization's file size limit isn't involved. The remaining `unreadable` reasons are `damaged` and `null`, the latter when no other reason fits.

```json
{"type": "not_applicable"}
```
An image or a text file gives this result, since Anthropic doesn't read labels from those kinds.

```json
{"type": "not_checked", "reason": "time_limit"}
```
The 1 second that Anthropic waits for labels ran out. `not_checked` means that labels weren't read or the read didn't finish. It can also carry `failed` (a failed, skipped, or unreliable read), `not_supported` (an upload route that doesn't read labels), or `null`.